**Review checklist for work from the Claude for Nonprofits fundraising skills**

With the fundraising skills in Claude for Nonprofits, used in Claude Cowork, the work is divided. You explain the task and hand over your organization's documents. Claude returns a draft with cited sources and a note of what is missing. Reviewing that draft before anyone uses it is your part. This checklist covers three outputs.

**The records map from `/where-things-live`**

- Did you read the entire map and fix any wrong location?
- Is every tool on the map connected, where a connector is available? A map entry tells Claude only where a record is kept, and Claude needs the connector to open it.
- Are any locations still unknown? Tell Claude you aren't sure, and it offers to search your connected tools. The map can be updated whenever the record turns up.

**The funder list from `/funder-and-grant-research`**

- Have you followed the source link for each funder?
- Does Claude's summary agree with the funder's website? Drop any funder where it doesn't.
- Has each deadline been confirmed on the funder's website? Deadlines and priorities change, so do this before planning around a date.
- Which details did Claude flag as unconfirmed? Ask the funder about those that aren't on its website.

**The draft report from `/grant-reporting`**

- Do the figures match your program and financial records?
- Has every bracketed placeholder been replaced with the missing figure or an explanation you wrote?
- If a result fell short or a budget line ran over, have you talked to your program officer before submitting?